**Structured outputs and the prompt in the Claude Agent SDK**

Structured outputs, the Claude Agent SDK feature that returns JSON validated against a developer-defined schema, can be added to an agent without changing its prompt. The SDK handles schema adherence automatically. Prompt edits remain an option for tuning what goes inside the fields. For a schema with lists of signals, for example, the instruction "Keep each signal under 10 words" asks for terse list entries.